**Q: Go has no sum types, so how does one `Tools` slice hold different kinds of tools for a managed agent?**

The SDK uses a union struct. In Claude Managed Agents (beta), `Tools` on `anthropic.BetaAgentNewParams` is a slice of `anthropic.BetaAgentNewParamsToolUnion`, and each element picks its kind by setting an `Of...` field. `OfAgentToolset20260401` selects the agent toolset, which includes tools such as web fetch and web search. `OfMCPToolset` selects the tools of a declared MCP server.

```go
Tools: []anthropic.BetaAgentNewParamsToolUnion{
    {OfAgentToolset20260401: &anthropic.BetaManagedAgentsAgentToolset20260401Params{}},
    {OfMCPToolset: &anthropic.BetaManagedAgentsMCPToolsetParams{
        MCPServerName: "github",
    }},
},
```

With those two elements, a single agent gets both the agent toolset and the MCP server's tools. The name `github` refers to a server declared in the same agent's `MCPServers` field.